**Q: I keep hearing about a "parallelization workflow" for apps built on Claude. What is it, step by step?**

It is a workflow pattern for getting better results from Claude on complex tasks, and it has three steps. First, split one complex task into several specialized sub-tasks. Second, run those sub-tasks in parallel, meaning simultaneously rather than one after another. Third, aggregate the results together in a final step. For example, an app that recommends a material for a part can split the job into one Claude request per material type, run those requests at the same time, and then hand all the analyses to a last Claude request that compares them and makes the final recommendation.